**Requests failing right after a CA was removed**

If an install of a Claude Enterprise MCP tunnel still depends on a certificate authority (CA) at the moment that CA is revoked, its requests break immediately. Two things end the outage: an Owner or Primary Owner adds the CA back, or you replace the CA. Prevention means confirming beforehand that no install uses it. That confirmation, valid for research preview tunnels on release 3.0.0 or newer, is what opens the procedure "Revoke an unused certificate".